**Q: Could a developer's Claude Code mod quietly swap out the instructions we ship in our managed `CLAUDE.md`?**

Not when the built-in guard loads. The guard, `sec-default@builtin`, is a policy mod that runs ahead of user-installed mods, which are plugins that run code inside Claude Code. It blocks a user's mod from rewriting four things:

- the system prompt
- your managed `CLAUDE.md` and other managed instructions
- the answer a mod gets when it reads settings
- the tool list and tool descriptions of a managed MCP server that has connected

The guard loads on machines with managed settings or a `managed-mcp.json` file, and in sessions on `/login` credentials for a Team or Enterprise plan.